**People keep saying "guardrail" in discussions of eval hill-climbing. What is one, and who decides which metrics count?**

Your choice of goal decides it. In a hill-climb on a Claude-powered app (run the eval, edit, re-run), the goal sets three things. It names the primary target for the analyzer, the step that studies results each round. It names the metric in which the stopping condition is phrased. And it turns every other recorded metric into a guardrail, a constraint that must not regress outside noise. The loop makes no attempt to improve a guardrail. If your goal is lower cost per request, for instance, cost is the target and the stopping metric, while accuracy and latency become numbers that only have to hold.